A novelist's continuity checker sends a whole fantasy trilogy, about 400k tokens, to Claude Fable 5.2 and asks for every contradiction. Writers wait at the screen for the report. The developer wants it produced faster and has padded the budget in case such a large prompt triggers a surcharge.

Fast mode fits, with up to 2.5x higher output tokens per second. Claude Fable 5.2 and Claude Mythos 5.2 carry the highest listed fast mode rates: $16 per million input tokens and $80 per million output tokens. The padding is unnecessary, because every listed fast mode price holds across the full context window, including requests over 200k input tokens. The 400k-token prompt costs $6.40 in input at the same $16 rate as a short one.

Claude Mythos 5.2 has limited availability, only for organizations verified through Anthropic's verification programs.